Two new incident responders start on Monday at a logistics company, and Thulani Nyambura, the admin, assumes she must file fresh paperwork with Anthropic before Claude will help them with malware analysis as it helps the rest of the team.

Her organization is already approved for Anthropic's Cyber Verification Program (CVP), which adjusts cyber safeguards for verified security professionals, so no reapplication is needed. In Claude Console, an admin adds the new people to the workspace that has the program. In Claude Enterprise, the admin adds them to the custom role that has it.

Conditions apply. The total must stay within the limit of the organization's CVP access tier, and everyone added must meet that tier's security requirements. For the Red Team Access and Specialized Access tiers, only people on the team named in the application can be added.